**The first attach of an EFS bucket can't be undone**

An attach links a customer-owned Google Cloud Storage bucket to a workspace under Enterprise Frontier Safeguards (EFS, beta) on Claude Platform. After the first successful Admin API attach request, the External Storage, Anthropic's record of the bucket, can't be deleted. Saving or creating a workspace with the bucket selected in the Claude Console locks the storage destination the same way. From that point, no other Anthropic organization can use the bucket for customer-owned storage. Verify beforehand that your Console session, key or token belongs to the organization whose workspaces will use it.